Tomás has to tell his finance director which model setup to pay for, and the director wants a short answer backed by a chart. The sweep phase of Anthropic's eval-audit-and-sweep skill (anthropics/cwc-workshops) is organized around that kind of result. Before acting on Phase 2, Claude is told to read `references/sweep.md`. The file covers choosing the grid of models and parameters to test, instrumenting per-cell metrics (a cell being one combination in that grid), plotting the results, and stating a one-sentence recommendation. It also links out to harness-specific companion files where they exist, so a companion is available for some harnesses and not promised for all. The plot and the single-sentence recommendation are the parts Tomás can carry to his director.